Because Excel's Data Table feature needs manual intervention and cannot be automated through openpyxl, it does not suit a valuation workbook whose sensitivity tables have to function the moment the file is opened, with nothing left for the user to do by hand. Plain grids filled with ordinary formulas, written from Python with openpyxl, meet that condition. Those grids are what the dcf-model skill, which builds discounted cash flow (DCF) models and lives in Anthropic's anthropics/financial-services GitHub repository, instructs Claude to produce.